Bundle target IDs in the Claude Tag API (beta, Claude Enterprise organizations only) are opaque values. A Bundle target records one Bundle attached to one Slack channel or workspace, and its ID is never that channel's or workspace's own ID. The ID is also stable: a given Bundle and a given channel or workspace always have the same target ID, including after a detach followed by a new attach.